**"Arguments not substituting" in the command-development testing guide**

`testing-strategies.md`, from the command-development skill in plugin-dev (anthropics/claude-plugins-official), handles the issue "Arguments not substituting" in Claude Code slash commands in two steps. First, grep the command file to verify the dynamic argument placeholders `$1` and `$ARGUMENTS` are written correctly. Second, test with a simple command that contains only positional placeholders.

```bash
grep '\$1' .claude/commands/my-command.md
grep '\$ARGUMENTS' .claude/commands/my-command.md

echo "Test: \$1 and \$2" > .claude/commands/test-args.md
```